**Before I ship an MCP server that exposes resources, which security steps are actually non-negotiable?**

Three are mandatory in the Model Context Protocol (MCP) specification version 2026-07-28:

1. Servers MUST validate all resource URIs.
2. Binary data MUST be properly encoded. Binary resource contents travel as base64-encoded data in the `blob` field.
3. Servers MUST sanitize file paths when serving `file://` resources, to prevent directory traversal attacks, where a crafted path reaches outside the locations you meant to expose.

Two further measures are recommended at the SHOULD level rather than required: implementing access controls for sensitive resources, and checking resource permissions before operations.